**I assumed every method in the Anthropic C# SDK gives me a parsed, typed object. So why does `client.Files.Download` hand back an `HttpResponse`?**

That assumption doesn't hold for binary responses. Some Claude API responses, such as non-JSON data, shouldn't necessarily be parsed, so the C# SDK defines methods that return them as `HttpResponse`. Downloading a file is one such case. You identify the file with the `FileID` property of `FileDownloadParams`, a class in the `Anthropic.Models.Files` namespace:

```csharp
using System;
using Anthropic;
using Anthropic.Models.Files;

AnthropicClient client = new();

FileDownloadParams parameters = new() { FileID = "file_id" };

var response = await client.Files.Download(parameters);

Console.WriteLine(response);
```

To get at the bytes themselves, call `ReadAsStream()` on the `HttpResponse`.